**Q: My Claude Code settings still have an old `projectInstructions` value for the agents-md plugin. Does it do anything now?**

For now, yes. The option of agents-md, the built-in plugin that reads `AGENTS.md` as project instructions, was first keyed `projectInstructions` and is now `instructionFiles`. A value stored under the old key is honoured while `instructionFiles` reads as its default:

- `none` reads as `managed-only`
- `claude` reads as `claude-md`
- `agents-fallback` reads as `claude-md-or-agents-md`
- `both` reads as `claude-md-and-agents-md`

Any other value reads as `claude-md`, which adds nothing, and never as the default, which loads `AGENTS.md`. Once you set `instructionFiles` to anything but its default, the old key is not read and the transcript says to remove it.